**Q: We reach the model through Vertex, Bedrock, and Azure. Which credential types are off limits with Specialized Access in Anthropic's Cyber Verification Program?**

Each platform you use has its own prohibition under Specialized Access:

- **Google Vertex:** downloaded service account JSON key files are not permitted.
- **Amazon Web Services (Amazon Bedrock):** IAM user access key pairs (access key ID and secret access key) are not permitted. The exception is short-term Bedrock API keys that expire within 12 hours or the length of the Bedrock session, whichever is shorter.
- **Microsoft Azure (Azure AI Foundry):** API keys and exported service principal client secrets or certificates are not permitted.

On each platform, Approved Users and workloads must authenticate with short-lived credentials issued and managed by that platform's native identity service.